The README of the Claude Code Base Action, the GitHub Action that runs Claude Code in workflows, gives this warning: "Never commit API keys directly to your repository! Always use GitHub Actions secrets." It contrasts two ways of filling the `anthropic_api_key` input. Writing the key as a literal string exposes it, whereas referencing a secret is the correct pattern.

```yaml
# ❌ WRONG - Exposes your API key
anthropic_api_key: "sk-ant-..."
```

```yaml
# ✅ CORRECT - Uses GitHub secrets
anthropic_api_key: ${{ secrets.ANTHROPIC_API_KEY }}
```